**Q: My loop over `response.content` only knows `text` and `tool_use`. Anything else it should expect?**

Yes: `thinking` and `redacted_thinking` blocks. In a Claude API tool-use response, the model may emit a leading thinking block, so a loop that raises an error on unknown block types should have a case for both. The Claude Cookbook's parallel tool example for `claude-sonnet-5-5` handles them this way with the Anthropic Python SDK, where `response` comes from `client.messages.create`:

```python
for block in response.content:
    match block.type:
        case "text":
            print(block.text)
        case "tool_use":
            print(f"Tool: {block.name}({block.input})")
        case "thinking" | "redacted_thinking":
            pass  # the model may emit a leading thinking block; nothing to print
        case _:
            raise ValueError(f"Unexpected block type: {block.type}")
```

The loop prints text and tool calls, skips the two thinking block types, and raises a `ValueError` for anything else.